**We already have AI deployed across a couple of research teams and are working out how to expand it. My understanding is that Anthropic's life sciences webinar isn't only for first-time evaluators. Is that right?**

That's correct. Anthropic addresses "Claude for Life Sciences: Accelerating Discovery from Hypothesis to Breakthrough" to two groups: people who are evaluating AI for their research teams, and people who are scaling deployments they already have. Your situation falls in the second group. According to Anthropic, viewers come away from this on-demand webinar with practical insights on achieving measurable outcomes in four areas, namely drug discovery, experimental design, literature analysis and research efficiency.